**Q: Which Instagram and YouTube stats can Windsor.ai for Social Media pull?**

Windsor.ai for Social Media, a connector in the Claude marketplace, has a separate set of reports for each of the two platforms. For Instagram, you can ask for followers, reach, views and interactions, along with Reels average watch time and skip rate. For YouTube, the reports cover views, watch time and subscribers, plus traffic sources, search terms, retention and comments. Views appear on both lists. Traffic sources and search terms are listed for YouTube and not for Instagram, while reach is listed for Instagram and not for YouTube.